An empty folder and a box of scanned parish registers are all a genealogy hobbyist has so far. He would like Claude to turn his transcriptions into readable family narratives from C#, but he doesn't know which files to create by hand.

The standard C# quickstart for the Claude API leaves him only one file to edit. It runs in four steps:

```bash
dotnet new console
dotnet add package Anthropic
# edit Program.cs
dotnet run
```

Together, the first two commands provide the `.csproj` project file and the reference to the `Anthropic` package, the official Anthropic C# SDK. His own code goes in `Program.cs`, written as `using` lines followed by top-level statements, and `dotnet run` executes it. Because the project already references the package, `Program.cs` needs no `#:package Anthropic@*` directive; adding one there fails with `CS1024: Preprocessor directive expected`.